Three seconds is how long Slack waits for an acknowledgment before it retries an event. Uploading a file, creating a Claude Managed Agents session and streaming its progress are slow work, so the Claude Cookbook's Python Slack data analyst bot keeps them out of its mention handler. They run in a function named `start_analysis`, launched with `threading.Thread`. The handler itself, registered with `@app.event("app_mention")`, confirms receipt immediately by calling `ack()`, the acknowledgment callback supplied by Bolt for Python.